**Sixteen calls for one right answer**

An agent needed 16 calls to a calculator tool and 38.37s to compute a pH value, and it still scored as correct. A standard deviation problem cost 10 calls over 28.69s, and a sphere's surface area cost 7 calls over 20.41s, both also correct. An accuracy score alone would show none of this effort. These numbers come from the Duration and Tool Calls fields in the sample report of the Claude Cookbook's Python "Tool evaluation" notebook, published September 10, 2025, whose code sets the model to `claude-sonnet-4-6`.